**I'm new to the Claude Agent SDK. Where do I see how many tokens my agent used and what it cost? Does it matter whether I pick Python or TypeScript?**

You get usage at two levels. Every assistant message carries token counts for its step, which is one request/response cycle inside a `query()` call. The result message that ends the agent loop then gives a cumulative estimated cost in `total_cost_usd`, along with a cost breakdown per model. That dollar figure is a client-side estimate, not billing data.

Your choice of language doesn't change what you can measure. The TypeScript and Python Agent SDKs share one cost model and report at the same level of detail. They differ only in what the fields are called and in how deeply the per-step usage is nested inside the message.